**Worked Example: Matching an Incident to Tools in the Grafana Cloud Plugin for Claude**

Suppose an engineer has connected Claude to a Grafana Cloud stack through the Grafana Cloud plugin from the Claude marketplace. A service has slowed down, and the engineer wants to know which listed tools bear on each part of the problem. The listing supplies names without parameters, so this exercise matches questions to names and does not prescribe an order of calls.

*"Which requests are slow, and do the logs show errors?"* The closest names are `find_slow_requests` and `find_error_pattern_logs`.

*"What surrounds this service?"* The candidates are `describe_infrastructure` and `get_datasource`. The list also holds `describe_clickhouse_table` and `get_assertions`.

*"Who is on call?"* Two tools refer to on-call work, `get_current_oncall_users` and `get_oncall_shift`.

*"How do I track this as an incident?"* The incident tools are `create_incident`, `get_incident`, and `add_activity_to_incident`.

*"What else is available?"* Two further entries are `ask_assistant` and `generate_deeplink`.

Each question falls within the scope that the listing gives the plugin: querying metrics, logs, traces, and profiles, investigating incidents, and acting on dashboards and alerts. The example assumes that the engineer has a Grafana Cloud account and holds the Assistant Cloud MCP User role (a default for Editor or higher), and that an administrator has accepted the Grafana Assistant terms and conditions.